Five of six settings parse cleanly in the Slack configuration exporter at a ski resort operator, and the sixth throws a type error. The code expects one origin object for each of Claude's channel settings.

The failing field is `instructions`. In the Claude Tag API (beta, Claude Enterprise organizations only), a channel read with `include_inherited` set to `true` includes `sources`, which names the level that each value comes from. Instructions join the text of every level (channel, workspace and Slack defaults), so more than one level can contribute, and their source is a list. It remains a list when only one level supplies text:

```json
{
  "instructions": [{ "type": "slack_default" }],
  "environment_id": { "type": "default" }
}
```

The fix is to iterate over the `instructions` source, while reading a setting such as `environment_id` as a single object.